A financial modeler wants to paste six full sheets from her spreadsheet into a quarterly results note so that readers can see everything. The format checklist for the earnings-analysis skill, in the best-practices guide of the earnings-reviewer plugin in Anthropic's anthropics/financial-services repository, sets a much smaller allowance: an earnings update includes 1-3 summary tables, not comprehensive tables.

Every table she keeps needs three features: clear column headers, header row shading, and a source line at the bottom. The estimates table has an extra requirement. It shows old vs. new figures with a change column, which fits the guide's tip to show the work by moving from old estimates to new estimates with reasons. She should therefore reduce her six sheets to three summary tables at most.